**`prefix_binding_mismatch` is the only reason a prefix check test should fail on**

Among the `reason` values in the Claude API's `input_transformations` array (beta header `thinking-binding-controls-2026-08-01`), `prefix_binding_mismatch` is the one to treat as a test failure. It shows that content before a thinking block changed, on a preserved thinking model such as `claude-opus-5-6`. Don't assert that the whole array is empty. Such a test also fails after a model switch, when entries with `model_binding_mismatch` or `organization_binding_mismatch` are expected.

```python
entries = response.input_transformations or []
assert not any(entry.reason == "prefix_binding_mismatch" for entry in entries)
```

In this Python snippet, `response` comes from `client.beta.messages.create`.